**Leave and workspace skills in `employment-legal`**

In the `employment-legal` plugin from Anthropic's anthropics/claude-for-legal repository, `/employment-legal:log-leave` adds a new leave to the leave register. `/employment-legal:leave-tracker` checks open leaves for deadline alerts and required decisions. `/employment-legal:matter-workspace` manages matter workspaces, with the options new, list, switch, close and none; it is intended for multi-client private practice only.